Priya, who manages an online plant shop, typed "misc stuff, set up Tuesday" as the summary of the place where her support agent keeps its notes. She figured only her staff would ever see it.

The agent sees it too. As documented for the `anthropic_beta_memory_store` data source in the Anthropic Terraform provider, a memory store's `description` is included in the agent's system prompt when the store is attached. A memory store is a named container for agent memories, and the documentation advises wording its description to be useful to the agent.

The field is free text of up to 1,024 characters saying what the store contains, and it is an empty string when unset. Priya would do better with something like "Care notes and past questions about houseplants." The data source exposes `description` as read-only, so it shows the current text without changing it.